**I added our internal marketplace to `strictKnownMarketplaces` and thought Claude Code would install it for the whole team. Nobody sees it. Did I misconfigure something?**

Probably not. Allowlisting a marketplace permits it without registering it. When `strictKnownMarketplaces` is the only key you set in managed settings, each user can add an allowed marketplace themselves with `/plugin marketplace add`.

Claude Code registers just one marketplace automatically, the official Anthropic one, and it does so only when the allowlist allows it. Even that registration commonly misses some machines, such as those where Claude Code has run only through the VS Code extension. To pre-register your internal marketplace for all users, also list it under `extraKnownMarketplaces` in the same `managed-settings.json`.